**Edits still missing from the target document**

Sometimes figures that Claude was asked to carry from an Excel workbook into a Word memo don't appear, even once Claude's current action is done. In that case, telling Claude in the conversation to re-read the file, or to refresh it, may be necessary. This follow-up applies when working across Microsoft 365 apps with the Claude for M365 add-ins for Excel, PowerPoint, Word, and Outlook, which isn't supported via Bedrock, Vertex AI, Microsoft Foundry, or an LLM gateway.